"What exactly will this outside application be able to do?" The Azure administrator at a ferry operator wants that answered before helping the developer of a timetable chatbot let Anthropic use a key that the company keeps in its own vault.

The feature is Claude's customer-managed encryption key (CMEK) support for Azure Key Vault, and the access it needs is narrow. Anthropic's application, `anthropic-cmek-client-us`, receives one Azure role: **Key Vault Crypto Service Encryption User**. That role lets it read the key's metadata and use the key to wrap and unwrap other keys. The application requests no Microsoft Graph permissions.

In the Azure CLI, the assignment looks like this, where `<sp-object-id>` is the `id` of Anthropic's service principal:

```bash
VAULT_ID=$(az keyvault show --name <your-vault-name> --query id -o tsv)

az role assignment create \
  --role "Key Vault Crypto Service Encryption User" \
  --assignee-object-id <sp-object-id> \
  --assignee-principal-type ServicePrincipal \
  --scope "${VAULT_ID}/keys/<your-key-name>"
```